Claude Science, Anthropic's workbench app for scientists, can send large analysis jobs to two kinds of compute named in its June 30, 2026 beta announcement. One is the lab's own HPC (high-performance computing) cluster, reached over SSH. The other is the user's Modal account. Both are compute that the lab already uses.